`scope` is an optional field, of type `BetaFileScope` or null, in the file metadata that List Files (`GET /v1/files`) returns in the Claude API's beta Files API. It indicates the context in which the file was created, for example a session. The object has two members: `type`, whose value is `"session"`, and `id`, the ID of the scoping resource, such as the session ID.

```json
"scope": {
  "id": "id",
  "type": "session"
}
```